Delegating open-ended, complex tasks without leaving the workspace, whether coding or generating slides and spreadsheets, is what Notion Product Manager Eric Liu says Notion users can now do. Liu pointed to three capabilities that make this possible: handling long-running sessions, managing memory and delivering high-quality outputs over time. In Anthropic's case study, he explains that these are what Notion gained by integrating Claude Managed Agents.